Gareth manages developer tooling at an online retailer. Engineers complain about approving routine shell commands, but he doesn't want to give up isolating those commands. His company also delivers Claude Code policy from more than one managed source, and he isn't sure where a change belongs.

Claude Code can keep its Bash sandbox on and run sandboxed commands without a permission prompt when both keys are in the `sandbox` block:

```json
{
  "sandbox": {
    "enabled": true,
    "autoAllowBashIfSandboxed": true
  }
}
```

`enabled` turns the sandbox on, and `autoAllowBashIfSandboxed` lets most sandboxed commands skip the prompt. Both default to `false`. To set `autoAllowBashIfSandboxed` to `true` in managed settings, Gareth adds it to the `sandbox` block of the highest-ranked managed source. Commands that can't run in the sandbox still follow the regular permission flow, and from v2.1.345 the key approves nothing in auto mode.